A crash in `voice.utils.audio_preprocessing` on every `tau2 run` is what happens when Sierra's tau2-bench is installed on Python 3.13 without one extra package, and `pip install audioop-lts` supplies it. A second gap shows up at plotting time: tau2's dependencies do not include matplotlib, so the sweep plotter needs its own `pip install matplotlib`. Both warnings come from `references/tau2-bench.md` in the eval-audit-and-sweep skill of Anthropic's Picking the Right Model workshop.